A budget officer attaches a spreadsheet to a conversation and asks for a summary, but Claude can't open it. She has started pasting cells into the message box by hand. A slide deck and a very large PDF report give her similar trouble.

She is using Chat in Claude Desktop connected to Claude for Government, where the relevant feature is **Advanced file analysis in Chat**. It runs its commands in the app's own virtual machine, which includes Python. When Claude in Chat can't open an attached Word, Excel, or PowerPoint file, or can't work with a very large PDF, there are three likely causes:

- The app is out of date.
- **Advanced file analysis in Chat** isn't in effect for this user.
- Claude Desktop can't start Claude's workspace on the device.

Her IT team updates the app first, then has a tenant administrator or organization owner check her settings.